When answers must be right, it is tempting to wrap each one in verification: a graded outcome per reply, extra checker agents, or client code that loops to re-check. For Q&A agents, support agents and solvers on Claude Managed Agents (beta), none of the three should be built, even with high accuracy needs. Agents answering a stream of requests, like conversational sessions, are driven with plain `user.message` events.